Claude Mythos support for fallback credit is narrow on AWS. Amazon Bedrock lists Claude Mythos 5.1, and it is the only AWS platform with a Mythos model for this feature; Claude Mythos 5.2 appears on none of them. Claude Platform on AWS lists Claude Opus 5.6, 5.5 and 5, Claude Sonnet 5.6 and 5.5, and Claude Fable 5.2, 5.1 and 5. Fallback credit is a Messages API beta that makes retrying a refused request on another model less expensive.